**Validating identity assertions: use existing JWT validation**

An identity assertion is the signed JSON Web Token (JWT) that Claude sends to a connector's authorization server in Enterprise Managed Auth, which is available on Claude Team and Enterprise plans. The server validates it and returns an access token. For that validation, rely on the JWT validation built into the authorization server product, or on the library from that product's vendor. Writing signature verification by hand is the approach to avoid.